**If we put a token in a repo URL for a Claude Code agent, will it turn up in the compliance feed?**

Not in the `default_source_urls` field. On a `ccr_agent_updated` activity from `GET /v1/compliance/activities`, that field lists the agent's default repository URLs as they stand after the update, with each URL cut down to scheme, host and path. Credentials and query parameters are never included.

Two limits apply when you read it. The field is filled in only if the update changed the repositories, in which case "default_source_urls" appears in the `updated_fields` array. It also holds no more than 100 entries, so check the boolean `default_source_urls_truncated`, which indicates that more URLs were granted than the list shows.